**Q: Need to check a Google Doc before I send it out as a PDF. Does the Automations.app Google Docs plugin for Claude have anything for that?**

It does. The skill is called google-docs-accessibility-and-export, one of 12 skills in Google Docs Skills - Automations.app, a plugin in the Claude marketplace. According to the listing, it checks a Google Docs document for three things: readable structure, accessibility, and usable export. The export check names two formats, PDF and DOCX, so the same skill applies whether the document is going out as a PDF or as a DOCX file.